**Q: I've always pasted my API key into the constructor while hacking on my laptop. A teammate's TypeScript code just says `new Anthropic()` with nothing inside, and it somehow works. Where is it getting credentials?**

From the environment. In the Claude API TypeScript SDK (`@anthropic-ai/sdk`), a client built with no arguments resolves credentials on its own from any of three places: the `ANTHROPIC_API_KEY` environment variable, the `ANTHROPIC_AUTH_TOKEN` environment variable, or a profile created by running `ant auth login`.

```typescript
import Anthropic from "@anthropic-ai/sdk";

const client = new Anthropic();
```

Your teammate's version is the preferred one for local development, and hardcoding a key is discouraged. Set one of those variables or log in with `ant auth login`, then remove the pasted key from your code.